A sailing-weather briefing service took the token counts from its baseline eval, which ran at a higher effort level, and multiplied them by each newer Claude tier's prices. The strongest tier looked unaffordable at low effort, and the team nearly dropped it.

The arithmetic mixed two effort levels. In a model × effort cost search on the Claude API, the cost-plausibility screen that filters candidate tiers must project at matched effort. A token profile taken at a different effort overstates a low-effort cell by roughly the effort ratio. That error pushes toward silent exclusion: the tier leaves the grid, and only the on-fail extension trigger could recover it.

The preferred input is a low-effort profile, which the round-0 diagnostic already collects on the old model. If the team has only the baseline's own-effort profile, it discounts that profile by the effort ratio measured in round 0 and then applies the bar.